**Upgrade note: adopting the `auto` permission policy in a Java project on Claude Managed Agents**

Under the `auto` permission policy, a tool call made by a Managed Agents agent can pause for approval. Adopting the policy touches three places in a Java project.

**The dependency.** `BetaManagedAgentsAutoPolicy` requires Anthropic Java SDK 2.63.0 or newer, so a project on an older `anthropic-java` version raises it first.

**The imports.** The policy class sits in `com.anthropic.models.beta.agents`, alongside `BetaManagedAgentsModel`, `BetaManagedAgentsWebFetchToolConfigParams` and `BetaManagedAgentsWebSearchToolConfigParams`. Do not look for it in `com.anthropic.models.beta.sessions`, which holds `SessionCreateParams`, `BetaManagedAgentsAgentParams` and `BetaManagedAgentsSessionAsyncToolsEnabledParams`.

**The creation call.** The policy object is built with no arguments, as `BetaManagedAgentsAutoPolicy.builder().build()`. It becomes the toolset's default by way of `.permissionPolicy(...)` on `BetaManagedAgentsAgentToolsetDefaultConfigParams.builder()`. The finished minimal call looks like this:

```java
var client = AnthropicOkHttpClient.fromEnv();

var agent = client.beta().agents().create(AgentCreateParams.builder()
    .name("Coding Assistant")
    .model(BetaManagedAgentsModel.of("claude-opus-5-6"))
    .system("You are a helpful coding assistant.")
    .addTool(BetaManagedAgentsAgentToolset20260401Params.builder()
        .defaultConfig(BetaManagedAgentsAgentToolsetDefaultConfigParams.builder()
            .permissionPolicy(BetaManagedAgentsAutoPolicy.builder().build())
            .build())
        .addConfig(BetaManagedAgentsWebFetchToolConfigParams.builder().enabled(false).build())
        .addConfig(BetaManagedAgentsWebSearchToolConfigParams.builder().enabled(false).build())
        .build())
    .build());
```

The returned agent is reusable and versioned. Store its ID and pass it to later sessions, and keep this call in setup code, out of the request path. The event loop that streams session events answers paused calls: it replies `deny` for a run that no one is watching, and it must never reply `allow` to all of them.